A Claude inline visual, the diagram or interactive view built within a chat reply, can be redrawn with one thing changed. The user names the change and Claude rebuilds the same panels with the different input. For example, after an orbit visual for a planet, a user can ask Claude to rebuild it for a comet with a really eccentric orbit, revealing what holds and what shifts.